A setup-check failure left 369 of 370 tasks scored in the single run of Claude Fable 5.2 at `medium` effort on Anthropic's internal agentic-coding benchmark. That run is the reference for one cost comparison, in which another model spent under two thirds as much per attempt on the repository tasks. The cheaper model, running at its default effort of `medium`, was Claude Opus 5.5.